When an admin of a Claude Enterprise organization on usage-based billing wonders whether a few people account for most of the cost, two places hold the answer. The shape of the distribution, even or weighted toward a smaller set of members, appears in the Analytics dashboard as spend concentration. The people behind that shape can be found on the Usage page, where each member's spend so far this month sits next to their spend limit status. The Owner and Primary Owner roles have access to all analytics.